**Would shrinking old photos be safer than deleting them? I'm trying to keep Claude's earlier thinking valid.**

Both count as edits. Under preserved thinking on the Claude API, the history before a replayed `thinking` block must be unchanged. Dropping, downsizing or substituting a placeholder for an image or document in an earlier turn is diagnosed as `media_stripped` (kind `blocks_removed` or `blocks_modified`). A client-side media cap is the typical cause.

Three practices avoid it:

- Downscale at ingestion, before the image is first sent.
- When a tool produces an image, return it inside that tool's `tool_result`, so that server-side context editing can clear it later.
- Use a `file_id` only for bytes that would otherwise drift between requests.